La Growth Machine's extension for Claude is presented in its marketplace listing as needing no programming. The listing's wording is: "No coding required — just install, enter your API key, and start asking Claude about your outreach." The key in question is the user's own API key for La Growth Machine (LGM), a multichannel sales outreach platform.